Customer support and account management agents in the Agent SDK workshop breakouts (`anthropics/agent-sdk-workshop`, Python) work with customer and ticket data held in `customers.json` and `tickets.json`. Four ready-made tools cover that work: `lookup_customer` for customers, and `get_ticket`, `list_open_tickets` and `add_ticket_note` for tickets. To enable the set, a participant adds its tool category, `support`, to `TOOL_CATEGORIES` in the breakout's `config.py`.

```python
TOOL_CATEGORIES = ["support"]
```